Claude Platform on AWS and Claude Models on Google Cloud (Anthropic managed) depart from the Claude API in two ways that concern workspaces, the divisions of an organization that hold its resources. First, the request itself names the workspace it runs in. The Developer API key types that settle this on the Claude API do not apply. Second, Admin API calls that manage workspaces use the platform's own base URL and credentials.